**Test plan: integration checks for vault handling in a Managed Agents app**

*Scope.* The app stores each end user's credentials in a vault, a Claude Managed Agents resource that sessions reference by ID. These tests cover listing and credential replacement.

*Targets.* Vaults are part of the Managed Agents API, which is in beta for all models on the Claude API, Claude Platform on AWS, and Claude Models on Google Cloud (Anthropic managed). Run the suite against whichever of those three the app is deployed on.

*Fixture (Python SDK).*

```python
for name in ["first", "second", "third"]:
    client.beta.vaults.create(
        display_name=name,
        metadata={"external_user_id": "usr_abc123"},
    )
```

| Test | Action | Expected result |
| --- | --- | --- |
| T1: vault order | List vaults after the fixture runs | `third` precedes `second`, which precedes `first`, because results run newest to oldest |
| T2: credential order | Add two credentials to one vault, then list them | The later credential comes first |
| T3: paging | Create more vaults than one page returns | The app's helper keeps fetching pages until it has every vault |
| T4: key reuse, MCP | Archive a credential, then add another with the same `mcp_server_url` | The key is free, so the replacement can use it |
| T5: key reuse, named secret | Repeat T4 with a `secret_name` | Same outcome |

*Notes.* T4 and T5 retire the old credential with `POST /v1/vaults/{id}/credentials/{cred_id}/archive`, which is the call that frees a key for its successor. T3 exists because vault lists and credential lists both arrive in pages, so a helper that reads a single response can pass on small fixtures and still miss older entries in production.